Before provisioning an Amazon S3 bucket for Enterprise Frontier Safeguards (EFS), in beta on Amazon Bedrock, find out whether the model you plan to use needs one. For one named model the bucket is unnecessary if zero data retention is on, and AWS is the party that has to confirm it. That model is Claude Opus 5.6, so its data retention on Bedrock is the thing to check ahead of EFS setup. For other models, ask AWS before skipping the bucket.